The MCP connector on the Messages API did not pass tool-result images to Claude before the beta change that Anthropic announced on December 18, 2026. If a tool on a remote Model Context Protocol (MCP) server returned an image, Claude couldn't see it. What Claude received in its place was only a line of text saying that the tool had returned an image.